**Q: I'm new to FHIR. What values am I allowed to put in a patient's gender field, and what statuses can an observation have?**

Both fields draw on value sets, which are fixed lists of allowed values. The `fhir-developer-skill` in Anthropic's anthropics/healthcare repository gives four values for Patient.gender:

```
male | female | other | unknown
```

Observation.status has eight:

```
registered | preliminary | final | amended | corrected | cancelled | entered-in-error | unknown
```

The value `unknown` appears in both lists. The skill says that an invalid enum value must return `422 Unprocessable Entity`, so an endpoint that receives an Observation with a status outside those eight values should reject it with 422.